Does an expired upload count as a deleted upload? The Claude Files API makes no such promise, since expiry is not a guaranteed-deletion control. A Go developer who sets `ExpiresInSeconds` in `anthropic.FileUploadParams` has chosen when the file expires and should not assume more than that about its data. Anyone planning to depend on expiry for data handling should first open `https://platform.claude.com/docs/en/build-with-claude/files.md` and read the part titled File expiration.